`session.status_idle` with `end_turn` closes the typical sequence of a successful workflow run (one execution of an agent-written program) in Claude Managed Agents (beta). These events lead up to it:

1. `workflow_run.created`, with the run's name and `phases`.
2. `workflow_run.status_running`.
3. Phase events, along with one `session.thread_created` per thread the run creates, each carrying the run's `workflow_run_id`.
4. `workflow_run.status_ended` with `result: {"type": "completed"}`.

The agent gives its answer after the fourth step, and the idle event follows that answer.